# Troubleshooting: the browser couldn't be verified

**Applies to:** Claude Desktop on third-party (3P), when a user chooses **Sign in with Claude Console** or signs in to claude.ai for Import from claude.ai.

**Symptom:** Signing in or approving fails, and a message says that the browser couldn't be verified.

**Likely cause:** The firewall blocks a host that the browser check needs. The sign-in and approval pages of both Claude Console and claude.ai run this check from `hcaptcha.com` and `*.hcaptcha.com`. On claude.ai the check needs one more host, `captcha.claudeusercontent.com`. Cloudflare can run its own check of the browser from `challenges.cloudflare.com` before a page loads.

**Why the allowlist can miss them:** The in-app **Egress** list, which many firewall rules are exported from, can leave out the hosts for both of these features. It can do the same for the local Microsoft 365 connector and for automatic plugin updates in local Code sessions. These hosts have to be added by hand.

**Fix for Claude Console sign-in:** This flow applies to the Claude API with no static key and no credential helper, and its pages open in the user's default browser. Confirm that the perimeter firewall allows these hosts:

```
platform.claude.com
hcaptcha.com
*.hcaptcha.com
challenges.cloudflare.com
```

Add `api.workos.com`, `auth.workos.com`, and `sso.claude.com` if users reach Claude Console through single sign-on.

**Fix for import:** Allow `captcha.claudeusercontent.com` along with the two hCaptcha entries and the Cloudflare host. While the rule is open, check two other import hosts: `assets-proxy.anthropic.com` delivers the scripts of the claude.ai sign-in and approval pages, and `storage.googleapis.com` delivers the export download.